**Code review: Helm values for an MCP tunnel authorization server route**

A pull request adds a route so that Claude Enterprise can call a private OAuth authorization server through an MCP tunnel. The server's certificate comes from a private certificate authority (CA) that is not in the proxy's image. The proposed chart values are:

```yaml
gateway:
  config:
    routes:
      docs: http://docs-mcp.example.corp:8080
      auth: https://sso.example.corp:8443
    upstream:
      tls:
        include_system_cas: true
```

**Placement is correct.** For Helm, Argo CD, and `kubectl apply`, routes belong under `gateway.config.routes`. Docker Compose differs: it uses `routes` in `config/mcp-proxy.yaml` plus a `- name: auth` entry under `servers` in `config/tunnel-client.yaml`. The nesting is also right, since a dot in a name like `upstream.tls.include_system_cas` marks a nested key.

**The TLS change doesn't match this CA.** Setting `upstream.tls.include_system_cas` to `true` suits a public CA or one added to the proxy's image. Any other private CA calls for `upstream.tls.ca_file`, pointing to a bundle that holds the CA and is mounted in the proxy's container. CAs already in the bundle should stay.

**Merge rather than duplicate.** If the values already contain an `upstream` key, reuse it. Every route shares the proxy settings, so whatever `docs` needs has to survive the edit.

**Check the address.** The proxy allows the RFC 1918 private ranges by default. If `sso.example.corp` falls outside the allowed ranges, add the narrowest range covering it to `upstream.allowed_ips`. That list replaces the default, so it must also include the range that `docs` uses.

**Egress is missing.** This release has the chart's egress policy on, so the server must be added to `networkPolicy.egress.mcpServers`, a top-level value outside `gateway.config`. The list is empty today. Its first entry ends the default rule allowing all pods in the release's namespace, so add the other servers in the same change.